Tracing why Claude behaves a certain way in one Slack channel means walking upward: first the channel, then the workspace it inherits from, then the organization-wide Slack defaults in claude.ai that the workspace inherits from. This three-level hierarchy is how Claude Tag (Claude answering mentions in Slack) organizes its settings. How a value passes down depends on the setting, since each has a separate inheritance rule. The Claude Enterprise-only beta Claude Tag API audits these settings.